Lucía coaches executives and wants to know when each session actually began and how long it ran, which can differ from the calendar. Her developer uses the meeting dashboard example from the Zoom plugin in anthropics/knowledge-work-plugins, where two webhook events from Zoom supply those figures.

```javascript
case 'meeting.started':
  meeting.status = 'in_progress';
  meeting.actual_start_time = payload.object.start_time;
```

```javascript
case 'meeting.ended':
  meeting.status = 'ended';
  meeting.end_time = payload.object.end_time;
  meeting.actual_duration = payload.object.duration;
```

`meeting.started` fires when the host starts the meeting. The handler sets the status to `'in_progress'` and saves the start time as `actual_start_time`. On `meeting.ended`, the status becomes `'ended'`, and the end time and duration are recorded. The duration is in minutes, and the example's log line prints it followed by "min".